At most five nits per review, with the remainder summarized as a count: that limit keeps minor findings short in Claude's pull request reviews, and it sits under the heading "Cap the nits". Findings that would break behavior, leak data or breach a policy fall under "What Important means here", which treats style and naming as nits. Generated files in `src/gen/` and anything CI already enforces are listed under "Do not report". Bugs, Security and Compliance checks, with every finding tagged by its pass, come under "Passes". These four headings make up the sample `REVIEW.md` policy file in the AI-native SDLC playbook.